A test run has just ended, and Claude's last message was a call to `wait`. Two calls are now owed an answer, and the application settles both in a single `user` message on the Messages API. The first `tool_result` block responds to the `wait` call with text such as "A result arrived." The second holds the outcome of the slow tool, such as "227 passed, 1 failed: test_login". This pairing is how a wait ends with async tools, the feature for slow custom tools on Claude Opus 4.8 and newer models.